`transparency_log_leaf_index` is left off an Access Transparency event on the Activity Feed for just two reasons. One is that the organization is not enrolled in Access Transparency, either before enrollment or between an un-enrollment and a re-enrollment. The other is that the event was recorded before the organization's transparency log (beta) was created, which covers the earlier history of organizations that enrolled before the log was introduced. An event dated after log creation and inside an enrolled period is not expected to lack this log position.